A startup founder has completed the guided first session of Anthropic's computer-use-best-practices demo from claude-quickstarts. She has run a browser task and looked through its screenshots, and she asks what to try or read next.

The demo's `first-run` skill, the instructions Claude follows for that session, ends by offering two follow-ups and letting the user choose. One is trying the desktop tool, which needs the macOS Screen Recording and Accessibility permissions and moves the real mouse and keyboard. The other is exploring the dev UIs, where the tool panel lets a user call each tool by hand without the model in the loop:

```bash
python -m uvicorn dev_ui.tool_panel.server:app --reload
```

For deeper material, the skill has Claude point to two parts of `README.md`: **Configuration** and **Effective caching and context pruning**.